**Q: Customers who ask for new features always want a date. How does the first reply in Anthropic's customer-support plugin handle that?**

It declines to give one. The Feature Request template in the plugin's ticket-triage skill acknowledges why the requested capability would be valuable, says the request has been documented and shared with the product team, and states outright that no specific timeline can be committed to. If an alternative exists, the reply suggests it. Bracketed parts are placeholders to fill in:

```
Thank you for this suggestion — I can see why [capability]
would be valuable for your workflow.

I've documented this and shared it with our product team.
While I can't commit to a specific timeline, your feedback
directly informs our roadmap priorities.

[If alternative exists: "In the meantime, you might find
[alternative] helpful for achieving something similar."]
```